**Questions from a budget owner about server-side fallback billing**

*What is the feature, and where does it run?*
With server-side fallback, the Claude API takes a request that one model refused, retries it on another model, and returns a single response. It is a beta feature enabled with the beta header `server-side-fallback-2026-07-01`. Two platforms offer it, both in beta: the Claude API and Claude Models on Google Cloud (Anthropic managed).

*Is there a fee for turning it on?*
No. The feature adds no charge of its own. Every try by a model is called an attempt, and an attempt is priced at the rates of whichever model ran it.

*Can one request be billed for two models?*
It can. The attempt that answers is always billed. An attempt that starts writing and then declines is billed as well, and that bill covers output that a non-streaming response omits, so you can pay for text that your application never received.

*Which attempts cost nothing?*
An attempt that couldn't start is free, and so is one that sticky routing skipped. Sticky routing skips the first model on later turns of a conversation that keep the `fallbacks` field. A refusal that arrives before any output is the conditional case: it is billed only when its category is one of the billed categories.

*How do we know beforehand which rates might appear on the invoice?*
Have the developers name the fallback models in a list in `fallbacks`. The possible prices are then known in advance. The cost of that certainty is maintenance, because keeping the list current becomes your team's job.